**Tier boundaries and logging in the Stage 6 monitoring loop**

Tier boundaries in Stage 6 (Maintain) of the AI-native SDLC playbook define what Claude may do at each level of a metric breach: logging only at 1σ (one standard deviation above the mean), read-only diagnosis at 2σ, and gated action at 3σ. They are enforced from version-controlled config, while permissions and managed settings deny the agent production access. Every invocation, finding and triage decision in the autonomous monitoring loop is logged with a timestamp.